A freelance developer has three requests from a bakery wholesaler. Claude should be able to compute delivery fees, the app should show a product list in a dropdown, and staff want a one-step way to draft the weekly order email. He is building a Model Context Protocol (MCP) server and needs to assign each request to a primitive.

A quick decision guide covers all three. To give Claude new capabilities, use tools. To get data into an app for UI or context, use resources. To create predefined workflows for users, use prompts.

Applied here, the fee calculation becomes a tool, the product list becomes a resource, and the order email becomes a prompt. These are high-level guidelines, meant to help with picking the right primitive for a specific use case.